A retired schoolteacher has a nephew who says he holds some Anthropic shares and wants to sell her a slice. He offers to write up a simple agreement between the two of them and sees no reason to involve the company.

A private agreement like that does not get around Anthropic's rules. Both classes of Anthropic stock, preferred and common, carry transfer restrictions written into the company's bylaws. Under those restrictions, a sale or transfer of Anthropic stock, or of any interest in that stock, is void unless Anthropic's Board of Directors has approved it. A void transfer is not recorded on Anthropic's books and records. Whichever class the nephew holds, and whether he sells shares outright or only an interest in them, the question that decides the deal is whether Anthropic's board approved it.